Tomás has a meeting tomorrow with four people from a hospital supplier, and he has met only one of them. His usual routine is an hour of digging for account history, looking up each person, and sketching talking points on a sticky note.

The `/call-prep` skill in the Sales plugin for Claude Cowork is built for that hour. It prepares a seller for a sales call with three things: account context, attendee research, and a suggested agenda.

To use it, Tomás adds the Sales plugin and opens `/call-prep` in Cowork. The same plugin includes `/pipeline-review`, but that skill analyzes the health of a pipeline of deals, so `/call-prep` is the right choice for a single upcoming conversation. In organizations where an admin manages plugins, the Sales plugin may not be available yet.